A `404` from `GET /v1/organizations/connector_requests/{directory_connector_id}/requesters` can look as though the path is wrong when the real cause is a missing beta header. The Claude API answers a request that lacks this header just as it would for a nonexistent endpoint. To avoid that, each List Connector Request Requesters call must carry `anthropic-beta: ce-connectors-2026-09-16`. The beta Connectors API behind it is open only to Claude Enterprise organizations, not Claude Platform (Claude Console) organizations or those with HIPAA readiness enabled.